`delivery_health.traces` is where a telemetry destination's `last_error`, `last_error_at` and `last_success_at` are read since version 1.22.0 of the Anthropic TypeScript SDK (2026-12-16). That release removed the deprecated fields from beta telemetry destinations, so the three values are no longer read directly under `delivery_health`. The API's response to a delete also changed and has `telemetry_destination_id` instead of `id`.

```ts
// destination is a telemetry destination
destination.delivery_health.traces.last_error;
destination.delivery_health.traces.last_error_at;
destination.delivery_health.traces.last_success_at;
```